**I typo'd the path in my MCP server's URL and `sessions.create` happily returned a session. Isn't that a bug?**

It's expected. Claude Managed Agents (beta) neither tests the connection to an MCP (Model Context Protocol) server nor tries your vault credentials when it creates a session, so getting a session back says nothing about either. It does check each declared host against the environment's networking, but a wrong path leaves the host unchanged.

The failure reaches you afterward, as a `session.error` event. That event identifies the affected server through `mcp_server_name` and includes a `retry_status`. The server name field is spelled `mcpServerName` in Java and PHP, `McpServerName` in C#, and `MCPServerName` in Go. Watch for these events if you need to know that MCP actually works.